**An in-house model name vanished**

A platform engineer at a retailer turned off the Sonnet family in Claude Desktop on third-party (3P). The next morning, the gateway's own name `acme-claude-sonnet` had disappeared from the picker too, although nobody had blocked that name.

```json
{
  "inferenceModels": [
    { "name": "acme-claude-sonnet", "behavesAs": "claude-sonnet-5" }
  ],
  "deniedModels": ["sonnet"]
}
```

This is expected. The `behavesAs` field names the Claude model behind an ID that Claude Desktop can't identify, such as a gateway routing alias. In Claude Desktop 20.10192.0 or later, `deniedModels` lists the models to turn off, and an entry that turns off a Claude model also turns off each ID in `inferenceModels` whose `behavesAs` names that model. Here `sonnet` covers `claude-sonnet-5`, so the alias mapped to it is off as well. The engineer doesn't need to list such aliases separately.